**Eligibility list version: control missing or version missing**

**Eligibility list version** in the Claude Console can be incomplete in two ways for a platform offering Enterprise Frontier Safeguards (EFS). If the control itself is absent, the Console can't record a list match, and a customer you found on the eligibility list is marked with the API. If the version you matched against doesn't appear under the control, begin by matching that customer against the newest eligibility list.